Before following any Claude Console link while setting up Enterprise Frontier Safeguards (beta) on Claude Models on Google Cloud (Anthropic managed), enter through Google Cloud. Visit console.cloud.google.com/agent-platform/claude-platform, pick the project, choose **Anthropic managed**, then click **Open Claude Console**. A link otherwise uses the browser's current Anthropic organization. As a check, open **Settings** > **Organization** and look for the project's number (the ID doesn't count) beside **Google Cloud project number**. No such row likely means a different organization.